**Glossary for Resumable Messages (beta)**

These terms belong to Resumable Messages, a Claude Platform feature in beta under the header `resumption-2026-10-08`. Supported models include `claude-opus-5-6`, `claude-sonnet-5-6`, `claude-haiku-5-5` and `claude-opus-4-8`.

**Resumable Messages.** A way to resume a turn that Claude has not finished. A developer decides whether to use it, and its rules cover the requests that enable it.

**Resumption token.** The value that a client sends to continue an unfinished turn. It arrives only at the end of a response, so a turn's first request can't be resumed if its connection drops. Tokens are limited in both lifetime and size. An expired token produces a 400 `invalid_request_error` with the code `resumption_token_unusable`.

**Stop with no token.** A response that leaves the turn unfinished and supplies no token. The client can resend an earlier resuming request while that earlier token is still valid, start the turn again, or send a `user` message that asks Claude to continue.

**Resuming request.** A request that carries the token together with the blocks of the turn. Request rules define which fields may differ at this point. If a field, a beta header, the user profile or a block differs from what the token allows, or `max_tokens` is too low, the API answers with `resumption_request_changed`. A change in key order can count as a difference.

**Feature-specific output.** The feature defines its own handling of response fields, stop reasons and stream events, so a parser has to account for all three.

**Replayed delta.** A stream delta marked `replayed: true`. The display skips it when that output is already on screen, but the client still builds the block from every delta.